**Signing up before querying fraud data in Claude**

A free sign-up at fingerprint.com is the route for anyone who is new to Fingerprint and wants to query its device intelligence data from Claude. Those who already have an account begin by connecting it. That account connection is the starting step given for the Fingerprint MCP Server, the fraud prevention connector that Fingerprint lists in the Claude marketplace.